An endpoint of the form `<resource-name>.services.ai.azure.com` is what Claude Desktop on 3P (third-party) builds to reach Microsoft Foundry. The variable part comes from the Microsoft Foundry resource that the administrator created in the organization's subscription through the Azure portal. Organizations that place their own gateway or proxy between the app and Microsoft Foundry have to supply the same value. That value is the resource name, which should be recorded when the resource is created.